**Q: Canopy BUILD_PLAN.md, integration scenarios 3 through 12. Topics?**

Canopy is the JIRA-like project management app specified in prompts/canopy/BUILD_PLAN.md, part of the archived repository anthropics/riv2025-long-horizon-coding-agent-demo. Its final integration test assigns these topics to scenarios 3 to 12:

- Scenario 3: Kanban board drag and drop
- Scenario 4: epic and child issue management
- Scenario 5: search and filtering
- Scenario 6: the sub-task workflow
- Scenario 7: board column customization
- Scenario 8: comments and the activity log
- Scenario 9: reports and dashboard
- Scenario 10: keyboard navigation
- Scenario 11: data export and import
- Scenario 12: theme and preference persistence

Each one is a numbered sequence of user actions and verification steps.